**Giving scheduled Managed Agents sessions a repository or credentials**

Sessions fired on a schedule in the Claude Managed Agents beta may need a GitHub repository, vault credentials or a spending cap (in cents, so `"500"` is $5). No deployment-specific shapes are needed for these. The optional fields known from CreateSession, among them `resources`, `vault_ids` and `budget`, go directly in the CreateDeployment body.

```json
{
  "agent": "agent_abc123",
  "environment_id": "env_abc123",
  "resources": [
    { "type": "github_repository", "url": "https://github.com/owner/repo", "authorization_token": "ghp_..." }
  ]
}
```